General document and account work, as opposed to work on one document type, is grouped under a single naming prefix in a commercial real estate connector from the Claude marketplace. The names are `cre_read_document`, `cre_read_pages`, `cre_search_text`, `cre_prepare_upload`, `cre_open_upload`, `cre_combine_pdfs`, `cre_delete` and `cre_account`. All eight begin with `cre_`, and they are tools of CREparser Deal Review.